**Q: Who grants access to self-hosted Claude Managed Agents? A colleague in another team already uses it, but I can't see anything.**

Access to self-hosted Claude Managed Agents is requested through your Anthropic account team, so contact them if your organization doesn't have it yet.

You may not need a new request, though. If you belong to a Claude Console organization that already has access, which could be the one your colleague works in, sign in to the Claude Console at https://platform.claude.com and switch to that organization. Then reload the page you were trying to read. If you aren't a member of an organization with access, the account team is the route.